`injection_location` is a setting on environment variable credentials in Claude Managed Agents vaults. It controls where the credential's value is substituted into the agent's outbound requests. The substitution takes place at egress, meaning as the request goes out, and the setting selects the request headers, the request body, or both. Vaults have supported it since June 30, 2026.